**We're on Amazon EKS, not Google Cloud. Do I have to build the pod-per-session plumbing for Claude Managed Agents from scratch?**

No. Anthropic publishes a Helm chart named `cma-sandboxes`, together with its images, for exactly this job in Managed Agents (beta). It works on Amazon EKS as well as on Google Kubernetes Engine (GKE) and other clusters, and it runs one sandbox per session on a Kubernetes cluster that you own. The plumbing you're describing is the chart's dispatcher: it polls your environment's work queue and assigns each session a dedicated pod. You still have to prepare the cluster first, for example with nodes that run gVisor.